Threshold compaction is the kind of Claude API compaction whose block follows the messages it summarizes, and the API discards those messages for the caller. On-demand compaction, the beta under header `compact-2026-09-04` where the application requests a summary with the `compaction` parameter, inverts both points. Its block goes at the front of `messages`, and the application must remove exactly the messages that were summarized. History-handling code written for threshold compaction therefore does not carry over to on-demand compaction as is.